**Q: Besides the p-value, what is Claude told to include when it reports a test result with the Data Analyst plugin?**

Three things, always. The statistical-analysis skill in Anthropic's Data Analyst plugin lists the effect size, the confidence interval and the business impact. Effect size is how big the difference is; the skill's example is "Variant B improved conversion by 0.3 percentage points". The confidence interval is the range of plausible true effects. Business impact is what the difference translates to in revenue, users or other business terms. The skill asks for these because a difference can be statistically significant yet practically meaningless, which is common with large samples.